Batch support extends to all server tools in the Claude API, that is, tools such as web search and web fetch that the API executes. Inside a batch, the agentic loop that carries out those tool calls behaves as it does for a synchronous request, except that the iteration limit per turn is higher. Typical workloads are enriching a dataset with information from the web, checking a large set of documents against current sources, and running analysis code over many files.